**Worked example: explaining model and effort changes after an upgrade to Claude Code 2.1.117**

Priya has a Max subscription and works in a repository that pins a model, meaning that the project's settings name the model to use. She upgraded Claude Code to 2.1.117, released on April 22, 2026, and noticed three differences.

**Her model choice survived a restart.** She had picked Sonnet 4.6 with `/model`, and it was still active the next morning although the project pinned a different model. Release 2.1.117 made `/model` selections persist across restarts even in that situation. A colleague who had never chosen a model saw a note in the startup header instead, because the same release made the header show when the active model came from a project or managed-settings pin.

**Her effort level read `high`.** Effort is the level that `/effort` tunes between speed and intelligence. Release 2.1.117 raised the default from `medium` to `high` for Pro and Max subscribers on Opus 4.6 and Sonnet 4.6. Priya matched both conditions, the plan and the model.

**Her OpenTelemetry data showed the level.** In that release, `cost.usage`, `token.usage`, `api_request`, and `api_error` gained an `effort` attribute whenever the model supported effort levels, which let her group token usage by effort. Her `user_prompt` events for slash commands also carried the new `command_name` and `command_source` fields. The names of her custom and MCP commands were redacted until she set this variable:

```bash
export OTEL_LOG_TOOL_DETAILS=1
```